**Two problems that appear only in tmux**

Kenji, a systems programmer, lives in tmux. Since starting Claude Code there, he keeps sending half-written prompts when he presses Shift+Enter, and Kitty no longer alerts him when Claude finishes.

Both are defaults for Claude Code inside tmux: Shift+Enter submits instead of inserting a newline, and desktop notifications don't reach the outer terminal. He adds four lines to `~/.tmux.conf`:

```bash
set -g allow-passthrough on
set -g focus-events on
set -s extended-keys on
set -as terminal-features 'xterm*:extkeys'
```

Running `tmux source-file ~/.tmux.conf` applies them to the running server. For Shift+Enter, he then detaches from tmux, attaches again, and restarts Claude Code. That restart also covers notifications, which a visible pane sends to Ghostty, Kitty, or iTerm2. Before Claude Code v2.1.326, or inside tmux older than 3.3, he sets `preferredNotifChannel` to `"iterm2"`, `"kitty"`, or `"ghostty"` for notifications.